**In the Long-Horizon Coding Agent Demo, is it one GitHub Actions workflow that finds an approved issue, runs the agent and publishes the preview?**

Those jobs are split across separate files in `.github/workflows/`. In Anthropic's archived Long-Horizon Coding Agent Demo, `issue-poller.yml` polls for approved issues, running every 5 minutes. A second workflow, `agent-builder.yml`, invokes AWS Bedrock AgentCore, where the Claude agent is started to build the requested feature. The third, `deploy-preview.yml`, deploys the built app to CloudFront. An issue therefore passes from the poller to the builder, and the preview deployment comes after the agent finishes and the `agent-complete` label is added.